Finding memory-safety bugs before attackers do is hard with the usual tools. A fuzzer needs a hand-written harness for every entry point before it yields anything, while a static analyzer raises false positives in such numbers that reviewers give up on reading them. An alternative is an agent that reads the source itself, works out which inputs could corrupt memory, and reports findings in a form a reviewer can act on. The April 2026 Claude Cookbook tutorial "The vulnerability detection agent" builds that agent with the Claude Agent SDK, for use only on code the operator is authorized to assess.